On a Windows desktop at a print shop, a developer is connecting Claude to a private job-queue server, and the `cat > file <<EOF` commands from a colleague's Mac notes are of no use in his shell. The quickstart for MCP tunnels, in research preview on Claude Platform, has a PowerShell form: a here-string piped to `Set-Content -NoNewline -Encoding ascii -Path <file>`.

The tunnel proxy's config contains `$env:TUNNEL_DOMAIN`, set earlier to the tunnel's domain, and uses the double-quoted form:

```powershell
@"
listen_addr: ":8080"
tunnel_domain: $env:TUNNEL_DOMAIN
tls:
  cert_file: /data/tls.crt
  key_file: /data/tls.key
routes:
  echo: http://hello-mcp:9000
"@ | Set-Content -NoNewline -Encoding ascii -Path config/mcp-proxy.yaml
```

For `docker-compose.yaml`, the here-string is single-quoted. It opens with `@'`, holds the service definitions, and ends with this line:

```powershell
'@ | Set-Content -NoNewline -Encoding ascii -Path docker-compose.yaml
```